**Q: Edge case check on the Claude Code `db-reader` validator: what happens if the hook gets unreadable input, or input with no command in it?**

The two cases end differently. The example subagent's `validate-readonly-query.sh` is a `PreToolUse` hook script that reads JSON from stdin into `$INPUT` and then runs:

```bash
COMMAND=$(echo "$INPUT" | jq -er '.tool_input.command // ""') || { echo "Blocked: can't read hook input" >&2; exit 2; }
if [ -z "$COMMAND" ]; then
  exit 0
fi
```

When `jq` can't read the input, the script writes "Blocked: can't read hook input" to stderr and exits 2, which blocks the tool call. When the input is readable but the command is missing, `// ""` turns it into an empty string, and the script exits 0 without blocking the call.